**`force=True` on `work.stop` in the Python SDK**

`force=True` makes `client.beta.environments.work.stop` a force-stop of a session's work item, which is the session's entry in its environment's queue. On self-hosted Claude Managed Agents an administrator makes this call, and it ends the worker's token for the session.

```python
client = Anthropic()

work = client.beta.environments.work.stop(
    "sesn_local_011CZkZAtmR3yMPDzynEDxu7",
    environment_id="env_local_01595EKxaaTTGwwY3kyXdtbs",
    force=True,
)
print(work.state)
```

Check that the printed state is `stopped`. A session that was deleted produces a `404` error.